One of our data feeds is painfully slow some mornings. Will that hold up my whole client review prep?

The design aims to contain it. After the household's identity is confirmed, the `/pre-meeting` skill in Anthropic's Claude for Financial Advisors plugin pulls from all connected sources in parallel, so a slow or missing source degrades only its own section of the prep document and not the rest. There is one exception to everything going out together. When more than one connected system could answer the same source, such as two CRMs, that source's read waits until the advisor says which system is the book of record, meaning the one to treat as authoritative for that household's data.